During code review, Keiko notices that a teammate's monitoring script mentions a workspace twice, once in the web address and once in a header. The script reads the request caps for their game studio's Claude workspace on AWS, and she is about to flag the header as a copy-paste leftover.

The header matches the documented call. On Claude Platform on AWS, the example request for List Workspace Rate Limits (in the beta API reference) sends `anthropic-workspace-id: $ANTHROPIC_AWS_WORKSPACE_ID` in addition to the `$WORKSPACE_ID` path parameter, which is the ID of the workspace whose limits are listed:

```bash
curl https://aws-external-anthropic.$AWS_REGION.api.aws/v1/organizations/workspaces/$WORKSPACE_ID/rate_limits \
    -H 'anthropic-version: 2026-10-21' \
    --aws-sigv4 "aws:amz:$AWS_REGION:aws-external-anthropic" \
    --user "$AWS_ACCESS_KEY_ID:$AWS_SECRET_ACCESS_KEY" \
    -H "x-amz-security-token: $AWS_SESSION_TOKEN" \
    -H "anthropic-workspace-id: $ANTHROPIC_AWS_WORKSPACE_ID"
```

Two separate variables are involved, so Keiko leaves both in place. The example requests for `api.anthropic.com` and Google Cloud (Anthropic managed) don't include this header.